**Q: How does rfq-to-quote decide which geometry path a line takes, and can that change midway?**

The `rfq-to-quote` skill in Claude for Manufacturing calls this path classification (R1); the path determines how a line's estimating model is obtained. Claude reads `geometry_path` from the intake form line. When the form has no `geometry_path`, Claude classifies from `source_documents` and says that it did so.

The path can change. If the design step finds something intake could not see, Claude reclassifies the line and records why. For example, when the estimator names a different part's model on file as the starting point, a C2 line (build from the drawing) becomes a B line (adapt a prior part's model). An earlier revision of the same part never triggers that change.